Jonas is building an internal review screen where engineers see what Claude proposes to do before any work begins. He wants to display the proposal, link to a saved copy when one exists, and label proposals that came from a helper agent.

The `ExitPlanMode` built-in tool carries this data. In the Python Agent SDK it takes a single optional input, `plan` (`str | None`), which is the plan to show the user for approval. Its output includes these fields, among others:

```python
{
    "plan": str | None,
    "isAgent": bool,
    "filePath": str | None,
    "hasTaskTool": bool | None,
}
```

Jonas renders `plan`, the plan presented to the user. `isAgent` is True when a subagent called the tool, which gives him the label. `filePath` is present when the plan was saved to a file. The optional `hasTaskTool` reports whether the Agent tool is available in the current context.